**I put `auto` in `claudeCode.initialPermissionMode` so VS Code would always start in auto mode. Isn't that how it works?**

No, that setting doesn't take `auto`. In the Claude Code VS Code extension, `claudeCode.initialPermissionMode` pins the permission mode that conversations start in. You set it in your VS Code user or remote settings, and it accepts five values: `default`, `manual`, `acceptEdits`, `plan`, and `bypassPermissions`.

To start in Auto, where a classifier model reviews actions instead of you, leave `claudeCode.initialPermissionMode` unset and choose **Auto** once from the mode indicator at the bottom of the prompt box. The extension remembers that pick for new conversations. If auto mode isn't available, the conversation begins in Manual. A `bypassPermissions` value also falls back to Manual unless the **Allow dangerously skip permissions** toggle is on.